The setup interview is the short first step in every one of Anthropic's 12 legal practice-area plugins for Claude, which are packages of common tasks built around specific legal roles. During the interview, the plugin learns the team's practice: its playbook, its escalation chain, its risk calibration, and its house style. Anthropic's stated aim is for Claude's answers to be tailored to the team rather than generic.